The independent patch review in the Claude Security plugin for Claude Code takes place before a patch is delivered to you. An agent other than the one that wrote the patch carries it out. This reviewer runs your project's tests when it can, so a test run isn't guaranteed for every patch. It also reads the diff on its own terms, looking for anything new that the change might introduce.